**Q: Backgrounded MCP job in Claude Code. How do I check on it or kill it?**

Use /tasks. That is where Claude Code lets you both see MCP tasks and stop them. An MCP task is a tool call that an MCP server runs as a task, such as a build or a report export, which Claude Code moves to the background while Claude continues working. If you leave it alone, the result returns to Claude when the job ends. The feature was announced on Nov 6, 2026, as a public beta in the Claude Code terminal.